Copying Anthropic's sample Python SDK agent loop and then adding a text editor or bash tool to the request leaves a gap. The loop was written for a `tools` array containing nothing but `computer_toolset_20260801`, and its helper, `process_tool_calls`, responds to computer use member calls alone. When none of a turn's calls gets an answer, this check reports completion:

```python
tool_results = process_tool_calls(response)
if not tool_results:
    return messages
```

The fix is to dispatch the other tools' `tool_use` blocks in the same pass that handles Claude's computer actions.